# Test plan: a model router that requests thinking titles through `bedrock-runtime`

**System under test.** A support tool sends streaming Messages API requests through Amazon Bedrock's `bedrock-runtime` endpoint. It routes quick questions to a Claude Haiku model and longer ones to a Claude Sonnet model. The team wants thinking titles, the one-line progress messages that stream while Claude thinks. The feature is in beta on select models, so each request carries the `thinking-display-titles-2026-12-01` header and sets `thinking.display` to `"titles"`.

**Scope.** The plan follows the `bedrock-runtime` availability entry, which names specific models. The broader Amazon Bedrock entry, beta for "All models," is a different entry and does not describe this endpoint.

**Case 1: Claude Sonnet 5.6, 5.5 and 5.** These are listed as beta with no header warning. Confirm that the interface shows the latest title and ignores `thinking_delta` events whose `thinking` string is empty.

**Case 2: Claude Sonnet 4.6.** It is listed as beta, but Claude 4.6 and earlier models on this endpoint might reject the header with a 400 error. The test passes if titles stream, or if the router handles the 400 by resending without the header and with another display value.

**Case 3: Claude Haiku 5.5.** Listed as beta without the warning. Run the same checks as in case 1.

**Case 4: Claude Haiku 4.5.** Listed as beta with the rejection warning. Run the same checks as in case 2.

**Case 5: no title arrives.** A thinking block can contain several titles or none on any of these models. Confirm that the tool's own loading indicator stays visible until a title appears.